Yuki looks after the Macs at a small fitness-app startup and configures Claude through a file on each machine. The developers want Claude compiling and launching their app in a simulated phone again, and Yuki wants shell commands to remain sandboxed.

On Claude Desktop v5.1231.0 or later, a required sandbox turns off Claude's iOS Simulator tools in Claude Code Desktop (public beta, macOS). This `managed-settings.json` keeps the requirement and turns the tools back on:

```json
{
  "sandbox": {
    "enabled": true,
    "allowUnsandboxedCommands": false
  },
  "allowMobileSimulatorToolsOutsideSandbox": true
}
```

Build scripts and apps that Claude runs with those tools execute on the Mac outside the sandbox. After deploying the file, Yuki has the user of each Mac quit and reopen Claude Desktop so it reloads managed settings. For confirmation, one developer opens the simulator pane and asks Claude to build and run their app.